**`CMA_SERVER__API_KEY` in the `.env` of the release you start**

`CMA_SERVER__API_KEY` needs the new key in the `.env` file of the release being started if you replaced the server API key of a self-hosted Claude Managed Agents stack on Docker Compose. Without that, the old key works again after a database restore. Start `cma-server` from a terminal where `ANTHROPIC_API_KEY`, `ANTHROPIC_AUTH_TOKEN`, and `ANTHROPIC_BASE_URL` are unset, because Compose passes them to the service. Export `COMPOSE_FILE` there if you exported it for the stack, and reuse this terminal later to start the sandboxes.